**Q: Checking my understanding: a repeating Zoom meeting uses the same create endpoint as any other meeting, just with extra fields for the schedule?**

A: Yes. The Meeting Automation guide in the Zoom plugin (partner-built, in Anthropic's knowledge-work-plugins repository) posts to `https://api.zoom.us/v2/users/me/meetings` with `type: 8`, which means recurring with a fixed time, and adds a `recurrence` object. That object has its own `type` field, separate from the top-level one: 1 means daily and 2 means weekly. The field `repeat_interval` sets the frequency, so 1 on a daily meeting means every day. The guide's daily example includes these fields:

```javascript
{
  topic: 'Daily Standup',
  type: 8,  // Recurring with fixed time
  start_time: '2024-01-15T09:00:00Z',
  duration: 15,
  recurrence: {
    type: 1,  // Daily
    repeat_interval: 1,  // Every day
    end_times: 90  // 90 occurrences
  }
}
```